**Pre-launch checklist for a GitHub-connected agent on Claude Managed Agents**

A technical lead can work through these items before approving an agent that mounts GitHub repositories into its session sandbox.

1. **Release status is understood.** GitHub access is in beta, and that holds on every model, so switching models does not lead to a non-beta version.
2. **The beta header is in place.** Requests need `managed-agents-2026-04-01`.
3. **The platform is one of the three supported ones.** The capability comes through the Managed Agents API on the Claude API, on Claude Platform on AWS, and on Claude Models on Google Cloud (Anthropic managed).
4. **Zero data retention (ZDR) status is recorded correctly.** The feature is not ZDR eligible. Self-hosted Managed Agents under Legacy ZDR is the one exception.
5. **HIPAA status is recorded correctly.** The feature is not HIPAA eligible, and the same is true of every Managed Agents sub-feature.
6. **Someone owns transcript deletion.** A session is a stateful resource, with or without a mounted repository, and its transcript remains until the developer deletes it.
7. **The endpoints in scope are listed.** The data-handling terms cover `/v1/agents`, `/v1/sessions` and `/v1/environments`.
8. **Inputs beyond source code are planned.** When the agent needs material that lives outside the repositories, files can be mounted in the sandbox alongside them.
9. **Extra tools are planned.** When the GitHub MCP server does not cover a task, the MCP connector can attach more MCP servers to give the agent additional tools.
10. **Tokens are narrow.** Fine-grained personal access tokens with the minimum required permissions are the recommended kind, and tokens with broad account access should be avoided.